An agent loop built on the Claude API sometimes fails to finish and keeps making calls. The application's own code can count calls and end the task at a fixed number, which is a cap on calls per task. Because the model can't see that cap, the application can also tell it, on the turn before, that its next call is its last. That visible but unenforced notice is the last-call message.